**Q: I'm writing my first sub-agent with the Claude Agent SDK in Python, and I can't tell `description` from `prompt`. Aren't they the same thing? And do I have to choose a model?**

They serve different readers. In an `AgentDefinition`, the object that defines a sub-agent, `description` tells the orchestrating main agent when it should use this sub-agent. `prompt` is the sub-agent's own system prompt. The other two fields are `tools`, the sub-agent's tool allowlist, and `model`, an optional override, so you can omit it. The Agent SDK workshop demo sets `model="haiku"` to get a cheap and fast worker:

```python
AgentDefinition(
    description="Gathers raw information about a company...",
    prompt="You are a thorough research analyst...",
    tools=[...research tools...],
    model="haiku",
)
```